Clicking quickly through enrollment, an admin for a print shop's job-ticket assistant figures that any wrong answer can be edited tomorrow. Two of them can't be, at least not by the shop.

The Verification Portal can ask about use and about protected health information (PHI) before a company accepts the terms for Enterprise Frontier Safeguards (EFS), in beta on Claude Platform. A customer can't switch from **Customer use** back to **Internal use** alone, nor remove a record that an organization doesn't process PHI. Both go through Anthropic support, and removing that record can end EFS access and make API requests fail. Support also handles some switches the other way, from **Internal use** to **Customer use**, for example for organizations whose company accepted the terms, or that have Cyber Verification Program access or any form of zero data retention.